**Study questions: what Claude's prompt cache holds**

These questions cover prompt caching as it applies to Claude on Amazon Bedrock. Prompt caching is the feature that keeps Claude's work on an input so that later requests can reuse it.

**What sequence does Claude follow when a request arrives?**
There are four steps. Claude tokenizes the prompt, creates embeddings for each token, adds context based on the surrounding text, and finally generates output text.

**Which of those steps count as preprocessing?**
Tokenizing, creating embeddings and adding context. These three are performed on the input message, and they are complete before any response text is generated. Generating output is the fourth step and is separate from them.

**What does prompt caching store?**
It stores the preprocessing work. Rather than discarding the results of those three steps after replying, Claude places them in a cache.

**How is the cache organized?**
It acts like a lookup table. A specific input message is mapped to the computational results that correspond to it. For a message beginning "Summarize this long text", the entry pairs that message with the outcome of tokenizing it, embedding its tokens and adding context.

**A classmate says the cache is a store of Claude's finished answers. What is the correction?**
The cache maps input messages to the preprocessing done on them. That work comes from the three steps that precede output generation, so what gets reused is the processing of the input.